How two skills actually played out is visible in their execution transcripts, the records of the winning and losing runs in a blind comparison. Four questions guide the side-by-side reading. Did either run hit errors or attempt a recovery? Where did the loser depart from optimal behavior? Which tools were used differently? How closely did each run keep to its skill's instructions? The skill-creator plugin's Post-hoc Analyzer agent asks them in step 3, "Read Both Transcripts".